Five departments at a furniture manufacturer now use Claude, and Ingrid from the AI program team must tell leadership whether this wave is finished. Claude Academy's rollout playbook calls the stage Expansion (Phase 2) and lists three conditions for leaving it.

Every onboarded department needs a maintained plugin, a package of skills and connectors, with a named owner. A workshop must have run in each department, and a majority of attendees must have built or adopted a skill, meaning instructions that tell Claude how to do a specific task. Requests about connectors and governance must flow through a defined process.

Ingrid finds that procurement has a plugin with no owner's name attached, so the first condition is unmet and the company is not yet ready for Phase 3, Scale and Monitor.